Aisha designs graphics for a team that builds a recipe server for AI assistants. She has been encoding dimensions in file names, such as `whisk-48.png`, hoping that client apps will guess how big each picture is. One of her drawings is a vector file with no fixed dimensions at all.

The Model Context Protocol (MCP) specification, version 2026-07-28, gives each `Icon` object in the `icons` array an optional `sizes` field. It is an array of strings: `["48x48"]` for one size, `["48x48", "96x96"]` for multiple sizes, and `["any"]` for scalable formats like SVG.

```json
"icons": [
  { "src": "https://example.com/whisk.png", "sizes": ["48x48"] },
  { "src": "https://example.com/whisk.svg", "sizes": ["any"] }
]
```

Only `src` is required, so `sizes` may be omitted. Clients that render icons MUST support PNG, while SVG support is a SHOULD and requires security precautions.